**Worked example: taking one agreement through SignNow from a Claude conversation**

Suppose a user keeps an agreement template in SignNow and has added the SignNow plugin from the Claude marketplace. The plugin's MCP server links Claude to that SignNow account and offers 16 tools. According to the listing, the user only has to describe each need in plain language. The steps below pair a request with the tools whose names match it.

**Step 1: find the template.** The user asks, "Which templates do I have?" The matching tool is `list_all_templates`, and `list_documents` is its counterpart for documents.

**Step 2: build and pre-fill the document.** Creating documents from templates and pre-filling them is one of the listed capabilities. The related tool names are `create_from_template` and `update_document_fields`.

**Step 3: request the signature.** For "Send this out for signature", the server has `send_invite`, along with a template version called `send_invite_from_template`.

**Step 4: check progress.** When the user later asks where the request stands, `get_invite_status` corresponds to tracking invite statuses.

**Step 5: collect the result.** Retrieving signed files is the last of the listed capabilities. The server's retrieval tools for documents are `get_document` and `get_document_download_link`. A further retrieval tool, `get_signing_link`, is named for a signing link rather than a download link.

Taken together, these steps cover the four things the SignNow listing says Claude can do: send signature requests, create and pre-fill documents from templates, track invite statuses, and retrieve signed files.